A marketplace directory packed into a `.zip` file can be tested for synchronization into claude.ai without the plugin marketplace being connected or stored. The caller uploads the `.zip` to the Claude API with a POST request:

```
POST /v1/organizations/plugin_marketplaces/validate_archive
```

A companion path, `validate_repository`, does the equivalent check for a marketplace in a public GitHub repository. The `.zip` version is the beta organization endpoint Validate Plugin Marketplace Archive.